# Decision guide: which call does an MCP app widget need?

This guide draws on the `build-mcp-app` skill of Anthropic's `mcp-server-dev` plugin. A widget is the interactive component that an MCP app shows in a sandboxed iframe within the chat, and `app` is its `App` object from `@modelcontextprotocol/ext-apps`.

**Has the user made a choice that Claude must hear about?** Call `app.sendMessage({ role: "user", content: [{ type: "text", text: ... }] })`. The message is injected into the conversation, and this is the typical route for reporting a selection.

**Should Claude know some state without a visible message?** Use `app.updateModelContext({...})`, which changes context silently and keeps the chat uncluttered.

**Does the user need to reach a web page?** `app.openLink({url})` opens it in a new tab and is required for outbound navigation. Neither `window.open` nor `<a target="_blank">` works, because the sandbox attribute blocks them; popups and direct navigation are unavailable.

**Is there a file to hand over?** Pass `name`, `mimeType` and base64 `content` to `app.downloadFile({name, mimeType, content})` for a download mediated by the host.

**Must the widget adapt to its surroundings?** The theme, host CSS variables, `containerDimensions`, `displayMode` and `deviceCapabilities` come from `app.getHostContext()` and `app.onhostcontextchanged`.

**Is a different display wanted?** `app.requestDisplayMode({mode})` asks the host for `inline`, `pip` or `fullscreen`. For an iframe whose height follows the rendered content, construct the object with `new App(info, caps, {autoResize: true})`.

**Is the widget turning into a sub-app?** The skill advises against building one inside the iframe. Widgets should be small and single-purpose ("A picker picks. A chart displays."), so the work should be split into multiple tools with focused widgets.